Members of a Team or Enterprise organization depend on an Owner acting first before they can use Claude's research plugins, known as Claude Science. The Owner enables the feature at claude.ai/admin-settings/claude-science, which is the **Claude Science** page under **Organization settings**. An Owner may also install the plugins for members. If that hasn't happened for a particular person, that person goes to claude.ai/science and adds them.